**A handoff conversation: the key ARN goes from AWS to Claude Enterprise**

Dana created an AWS KMS key. Ravi, an Owner of a Claude Enterprise organization, is about to add it as the customer-managed encryption key (CMEK).

**Dana:** The ARN is ready. Which team gets it first?

**Ravi:** There's no first team. CMEK on Claude Enterprise covers the entire organization, and we can add just one key. We can't remove it afterward or swap it for another.

**Dana:** Then nobody should delete this key.

**Ravi:** Right. If it's deleted, Anthropic has no way to recover the data it protects.

**Dana:** Did you try this anywhere else?

**Ravi:** I used a separate organization. Adding the key switches off or changes some features for all users, so I wanted to see that before touching the main one. Once the key is added here, I'll send everyone the list of changed features.

**Dana:** Walk me through the screens.

**Ravi:** In claude.ai I open **Organization settings**, go to **Data and privacy**, and find **Encryption keys**. I click **Add key**, fill in a **Display name**, and select **AWS KMS**. There's a checkbox to confirm I've read the CMEK documentation, and then **Continue**.

**Dana:** And then my ARN?

**Ravi:** One check comes first. The dialog shows an **Organization ID for the key policy**. Is that value in the policy you wrote?

**Dana:** It's there.

**Ravi:** Good. Claude Platform admins make the same check. Now I paste the ARN into **KMS key ARN** and click **Add**.